After years of running a museum's ticketing reconciliation, an office manager has finally written the process down. It reads clearly to him, but he suspects that is because he already knows it. How can he tell whether anyone else could follow it? The third tip in the `/runbook` skill of Anthropic's Operations plugin is to "Test the runbook", a runbook being a step-by-step procedure for a recurring task. The method has two parts. First, have someone unfamiliar with the process follow the document. Second, fix the places where that person gets stuck. For him, this means asking a colleague who has never done the reconciliation to work through it from the page, noting each point where she stops, and revising those points. The `/runbook` skill updates runbooks as well as creating them, so he can use it for the revision.